`BetaPluginVersion` is the object returned by Create Plugin Version in the Claude Plugins API for Claude Enterprise organizations. Its `type` is always `plugin_version`, and it carries `id`, `plugin_id` and `created_at` (RFC 3339). Eight fields can be null: `components` (when not enumerated), `content_scan` (when not scanned), `created_by` (when not recorded), `description`, `display_name`, `manifest_version`, `reach` and `release_notes`. A non-null `reach` is `remote`, `privileged` or `contained`. An excerpt:

```json
{
  "id": "pluginver_01KaZmQpRsTuVwXyZ2b4c6d8",
  "plugin_id": "plugin_01JyHfbRkZvD1gW7oTqXc3Ne",
  "reach": "contained",
  "type": "plugin_version"
}
```